The fingerprint comparison is the last step in retiring a setup token for a Claude Enterprise MCP tunnel. You print the certificate authority (CA) fingerprint of every install of the tunnel, and an Owner matches them against **Certificates** on the tunnel's page. It's needed because revoking a token leaves in place any CA that the token added. Do it once per setup token. If the stack connects through an HTTP forward proxy, don't expect that proxy's CA to be among the entries.